A parcel-tracking agent built on Claude Sonnet 5.5 started returning 400 errors on the day its developer added a system message asking the model to work harder on disputed deliveries. The beta value `mid-conversation-output-config-2026-07-01` was present, so the header was not to blame. The cause was the agent's thinking setting, `between_tools`.

Per-message `effort`, the beta feature that sets `effort` through `output_config` on a system message, works on Claude Sonnet 5.5 only with thinking on. Combining it with `between_tools` on that model returns a 400. Claude Haiku 5.5 has a matching restriction with a different value: there the 400 comes when thinking is `disabled`.

The developer has two fixes: turn thinking on in place of `between_tools`, or remove `output_config` from the system message.